# Decision Guide: Does a Task Need Claude's Extended Thinking?

Extended thinking gives Claude time to reason before its final answer. On Amazon Bedrock, whether to use it is a question for evaluation data, and the following questions are best answered in order.

**What accuracy does the task require?** Define a good result first. Without that target, nothing shows whether thinking earns its cost.

**Have evaluations been run and the prompt optimized?** If not, do that work now. Extended thinking becomes worth considering only when an optimized prompt still misses the accuracy that a complex task needs.

**Are the trade-offs acceptable?**

| Factor | Effect of extended thinking |
|---|---|
| Accuracy | Better on complex tasks |
| Cost | Higher, since all thinking tokens are paid for |
| Latency | Longer, since thinking takes time |

**How large should a manual budget be?** This question applies to models without adaptive thinking (the mode in which Claude sizes its own reasoning): Claude Haiku 4.5, Claude Sonnet 4.5, Claude Opus 4.5 and earlier. On them, `budget_tokens` controls how many tokens Claude can spend on reasoning. The lowest allowed value is 1024, complex problems may need more, and evaluations should identify the right figure.

**Should the setting stay?** Each time thinking is enabled on a new task, read the reasoning content from a few representative requests and run the evaluations again. Visible reasoning text is not evidence of a better answer. Keep the setting when the evaluations show an improvement over the result without thinking.